**Q: We keep our teams in Okta. Do I really have to rebuild every group by hand in Claude Enterprise before setting up role-based permissions?**

That depends on how your organization provisions members. With SCIM directory sync, you can sync groups from your identity provider (IdP), such as Okta or Entra ID, instead of creating them manually in Claude. Manual and synced groups can also be used at the same time.

The exception is provisioning mode. If your Claude Enterprise organization uses Invite only or JIT provisioning, SCIM-synced groups aren't supported, so only manually created groups work for role-based access control (RBAC). In that case, create them under Organization settings > Groups with "Add group," assign each to its custom roles, and add members.